Platform identification belongs to the scoping stage of a Claude cost audit. The code under review may target the first-party Anthropic API, Claude Platform on AWS, Claude Models on Google Cloud (Anthropic managed), Bedrock, Vertex, or Foundry. Feature availability varies among them, and a cost lever, meaning one way of reducing spend, is an option only where the platform offers the feature it depends on. Knowing the platform early filters the list of levers to consider.